Key attachment in customer-managed encryption keys (CMEK) on Claude Platform on AWS includes a check of the AWS KMS key. Attaching the key to a workspace makes one encrypt call and one decrypt call against it. A problem in the key policy therefore surfaces at this moment, and it can take the form of a KMS access error.